**Q: Do approval pauses only happen with `always_ask`?**

*We run our Claude Managed Agents tools under `auto`, so I left the approval handling out of our Go event loop. Safe?*

No, put it back. A tool call pauses for your decision in two situations: under `always_ask`, and also under `auto` when there is no determination for that call. In the Anthropic Go SDK you detect either case the same way, by reading `EvaluatedPermission` on the event that `stream.Current()` returns:

```go
current := stream.Current()
if current.EvaluatedPermission == anthropic.BetaManagedAgentsAgentEvaluatedPermissionAsk {
    // paused: this tool call needs your allow or deny
}
```

The field is read on the streamed event itself, so the check can sit at the top of the loop that reads `client.Beta.Sessions.Events.StreamEvents`, ahead of any type switch. Answer a paused call by sending a tool confirmation event.